One developer hands over a detailed specification for a complicated system and hopes for a correct first attempt. Another hands over a request with several intertwined threads and asks the model to work out what should happen next. Both situations match improvements in Claude Fable 5 over Claude Opus 4.8. The first is first-shot correctness on complex, well-specified problems, and the second is navigating ambiguity in complex, multithreaded requests.